**How to take a TRES export through tres-report-analyzer**

The tres-report-analyzer skill, part of the TRES Finance plugin for Claude Code, handles an uploaded TRES Finance XLSX report in three stages: identification from tab names and column headers, a script run with report-specific checks, and a structured summary ordered with the most important findings at the top.

**Identify the report.** The skill treats tab names as the primary signal. When a workbook has only a `raw_data` tab, the columns decide the type:

- COGS Lot columns: Cost Breakdown
- Rollup Parent TX Hash: Rollup Breakdown
- About 8 columns, one of them Sync Status: ERP Post-Sync
- Price Source: Asset Fiat Values
- Purchase Date and Remaining Quantity: Cost Basis Stack
- Sub TX Index and Is Taxable: Cost Basis Inventory
- Wallet registry columns: Organization Wallets
- Basic transaction columns: Transaction Ledger

If the type cannot be identified, Claude is instructed to say so and ask the user to confirm which report it is.

**Run the script.** The Python script `scripts/analyze_report.py` extracts the data:

```bash
python /path/to/skill/scripts/analyze_report.py "/path/to/uploaded/file.xlsx" --output /path/to/output.json
```

Its output is a JSON file of extracted metrics. Should the script fail, or not yet support the report type, the skill directs Claude to open the workbook directly with openpyxl and perform the analysis inline. For the detailed list of what to check in a given report type, Claude reads `references/analysis-playbook.md`.

**Present the findings.** The summary leads with the items that matter most.